A slide in a telehealth scheduling company's board deck quotes August 2026 Claude spend per project. Re-running the query weeks later gives different rows, and the developer must explain why.

Changes to past months are expected in Usage and Cost Analytics API reports by project or project tag (beta header `analytics-usage-cost-2026-08-24`). Start with two causes and use the organization's total for August to separate them.

If the total changed as well, usage and cost changed after the first query, which the API's data freshness rules allow.

If the total is the same, consider a move. Some usage from before December 15, 2026 (UTC) can change projects, and a move leaves the organization's total unchanged. August 2026 falls before that date.

The total comes from the same request with its group-by values left out, so saving it with each export makes the comparison possible.